A "stop", for Claude Code's sec-default mod, is the period while the engine reports that a mod the organization requires has stopped running. During it, the built-in copy of sec-default refuses prompts, commands, model requests, tool calls and agents, whoever starts them. It also refuses nearly all calls that a person's plugin makes on `$`, reads included. The organization's other plugins keep the rest of their calls, so a hook of theirs that needs no tool or model goes on judging. What tells the person of the stop continues past the user tier, where that person's installed plugins sit.